Tenants of a property management company report leaks and broken fixtures with photos, and Claude triages them using a lookup tool and a cached prompt. The developer wants to reprocess last year's reports cheaply in bulk and wonders how much of the live request survives the move.

Most of it does. The Message Batches API runs Messages API requests asynchronously at 50% of standard prices, and most Messages API features work inside a batch, including vision, tools and caching.

The developer checks the live request against a short exclusion list. A batch request can't set `stream`, `speed`, `fallbacks` or `max_tokens: 0`. It also can't use async tools, which means the wait tool or `status` on a `tool_result`. Anything on that list comes out before the request is written as the Go SDK's `anthropic.MessageBatchNewParamsRequestParams`; the photos, the ordinary lookup tool and caching stay.